`client.Beta.Organization.RateLimits.List` is a beta method of the Anthropic Go SDK (anthropic-sdk-go) that lists an organization's rate limits. It sends GET /v1/organizations/rate_limits, takes a context and a query of type `anthropic.BetaOrganizationRateLimitListParams`, and returns a `*pagination.PageCursor[anthropic.BetaOrganizationRateLimit]` together with an error. The organization-level `RateLimits` resource has no method other than `List`.

```go
client.Beta.Organization.RateLimits.List(ctx context.Context, query anthropic.BetaOrganizationRateLimitListParams) (*pagination.PageCursor[anthropic.BetaOrganizationRateLimit], error)
```